**Two ways customers use Qonto's operator agent: a comparison**

The operator agent is an AI agent in the app of Qonto, a banking and bookkeeping platform for businesses in eight European markets. It runs on Claude and handles high-frequency admin by routing each request to a specialized agent scoped to that task. The Claude customer case study on Qonto reports two invoicing customers with very different workloads.

| | First customer | Second customer |
|---|---|---|
| Who | A solo entrepreneur | A customer with 550 clients |
| Volume | Two or three new clients a day | 500-plus invoices a month |
| How the work was handed over | Day by day, as a routine | As a trial on his whole billing file |
| What the agent did | Client creation and invoice drafting in one go | Produced the batch in one shot |
| Reported result | Half a day of admin returned every month | He was weighing moving his entire client base to Qonto |

The first case is small and recurring, and its result is measured in time recovered. The second began as a test: the customer wanted to see whether the operator could generate the full batch at once, and it could. His move to Qonto was under consideration when the case study was written, not completed. At Qonto, the agents draft invoices and the customer confirms them before they are sent.

Both examples concern invoicing work that the operator already handled. Banking reconciliation, which the case study calls one of customers' most painful tasks, was listed as next on the roadmap for Qonto's agents.